# Code review: a Claude Code setup for a braille display

A teammate who reads with a braille display wants plain output from the Claude Code CLI permanently, and submitted this line for review:

```bash
export CLAUDE_CODE_ACCESSIBILITY=1
```

**Comment 1: the goal fits screen reader mode.** That mode gives plain, sequential text. It was built with and for screen reader users, and braille displays are among its other uses, alongside slow connections and transcripts. It needs Claude Code 2.1.181 or later.

**Comment 2: this is the wrong setting.** `CLAUDE_CODE_ACCESSIBILITY=1` keeps the terminal cursor visible for screen magnifiers. Despite its name, it is a separate feature and leaves screen reader mode off. The names that enable the mode are `--ax-screen-reader`, `CLAUDE_AX_SCREEN_READER=1` and `"axScreenReader": true`.

**Comment 3: permanence calls for the settings file.** The flag covers one session and the environment variable covers sessions in a terminal. The permanent method is an entry in `~/.claude/settings.json`:

```json
{
  "axScreenReader": true
}
```

If the file already holds other settings, add the `"axScreenReader": true` entry alongside them.

**Comment 4: notifications have their own control.** The teammate also asked where Claude Code's notification channel is chosen. Run `/config` in Claude Code and set it under notifications.

**Verdict.** Replace the exported variable with the settings file entry.